**One script behind a skill, a hook and a pull request check**

A skill in Claude Code is an advisory control, so a rule that must always hold needs deterministic backing. Claude Academy's secure-api-review example applies this to rule 4, which says fields tagged pii must never appear in logs or error messages. The hook that backs the rule has no separate checker of its own. It calls the script that the skill already tells Claude to run, and the check on each pull request calls it too. That shared script, at the repo root, is `scripts/check-endpoints.sh`.